**Keeping speed edits separately revertible**

Bundle prompt caching, lower effort and a new output shape into one patch, and a drop in answer quality can't be traced to any of them or undone in isolation. A reviewer also needs to see how well each edit to the Claude API code was verified: timed and eval-checked (measured), timed at most (quality not checked), or merely suggested (proposed). Both needs are met by delivering one diff per change, each with its tag.